Diego's cleanup script, written in Rust, removes old sessions and environments from his team's Managed Agents setup with `delete` calls. He copied the same pattern for a retired support agent and cannot find a matching method.

The method does not exist. In the Anthropic Rust SDK, the beta resource `client.beta().agents()` has no `delete`, although `client.beta().sessions()` and `client.beta().environments()` both do. What the agents resource offers is `archive(AgentArchiveParams)`. It sends `POST /v1/agents/{agent_id}/archive`, a `POST` rather than a `DELETE` request, and awaiting it returns a `BetaManagedAgentsAgent`, the same type that `create`, `retrieve` and `update` return. Diego changes that step of the script to call `client.beta().agents().archive(...)` with an `AgentArchiveParams` value and to expect an agent record as the result.